"Track spend by cost code with project tags" is the Claude Help Center article that tells a Claude Enterprise organization whether it is eligible for the Admin API for project tags. That API, in beta, sets labels such as `cost_code` = `CC-4410` on claude.ai projects so that usage and cost can be reported by label. Access is limited to eligible organizations, which makes the article the place to check. It is published at https://support.claude.com/en/articles/18251257-track-spend-by-cost-code-with-project-tags.